**Q: Strict sandbox mode is on, so whatever I type after `!` in Claude Code is sandboxed too, right?**

That assumption is wrong for most sessions. The `!` prompt is Claude Code's shell mode, where you type commands yourself, and in most sessions those commands run outside the sandbox. The value of `sandbox.allowUnsandboxedCommands` makes no difference here: `true` and `false` give the same result for shell-mode commands.

That setting concerns commands Claude runs. It decides whether Claude may retry one outside the sandbox with the `dangerouslyDisableSandbox` parameter. Strict sandbox mode, which sets it to `false`, limits Claude's retries, not the commands you enter at the `!` prompt.